Byte counts hold much steadier from run to run than elapsed seconds, which is why a latency report on skipped history uploads lists bytes per call and the number of large requests past the opening call next to its timing. That timing is time to first token (TTFT) on every call but the first, and retries and failed follow-up calls stay in the figure. This reporting pattern applies to message threads on the Claude API, whose follow-up calls are known as continues.